**Q: How does an advisor get back to the CAISey thread behind a Claude for Financial Advisors read?**

Through the session link. According to Anthropic's plugin, every answer from CAISey, CAIS's assistant, ends with a link under members.caisgroup.com/caisey/ to the full session transcript with citations and data visualizations. Claude is told to return the whole address under `sources:`, once per thread, whatever status the read returns:

```
CAISey session: <the address>
```

A read that a skill makes without a dispatch puts it where that skill says a source link goes. The link is where the advisor finds what the thread said, with its citations, and the session ID in it is the only record of the thread the plugin keeps.